**Can a listener return components in the email agent demo?**

Returning component instances is not limited to actions in the undated UI state proposal for the Claude Agent SDK email agent demo. A listener, such as one that parses calendar invites, could also include instances of the React components that display stored state. It would do so with this new optional TypeScript field:

```typescript
components?: ComponentInstance[];
```

The rest of the listener's return value consists of two required fields, `executed: boolean` and `reason: string`, plus the optional `actions?: string[]`. The type that defines this return value is `ListenerResult`.